Diego wrote a small shell script to label a Claude project, and it keeps getting `404`. He has checked the project ID twice and is sure it exists. A colleague doing the same thing with the `ant` CLI has no trouble.

The difference is a header. Update Project Tags, the Claude Admin API endpoint in beta for eligible Claude Enterprise organizations, requires this beta header on every request:

```bash
-H 'anthropic-beta: ce-project-tags-2026-10-09'
```

The SDKs and the `ant` CLI add it automatically, which is why the colleague's call works, but a hand-written curl request has to include it. Leaving it out produces `404`. The same status comes back when the organization doesn't have access to project tags, so if Diego still saw `404` after adding the header, access would be the next thing to check.